Claude Haiku 5.5 can run with thinking off on the Claude API through `thinking: {"type": "disabled"}` at `high` effort or lower. In that mode, when the output is JSON, it can skip a tool call that it needs. Requests that pair JSON output with tools you define should therefore use adaptive thinking, either by omitting the `thinking` parameter or by sending:

```json
{"thinking": {"type": "adaptive"}}
```